Two engineers at a consulting firm disagree. One wants a scheduled job that fetches Zoom meeting data and retries predictably when a call fails. The other wants an assistant that decides for itself which Zoom tool to use when a consultant asks a question.

The Zoom plugin's AI Companion Integration guide, in Anthropic's `knowledge-work-plugins` repository, describes routing modes that cover both positions. It recommends the **zoom-rest-api** skill for deterministic backend jobs, strict retry behavior and explicit endpoint control, which describes the scheduled job. It recommends **zoom-mcp** when an AI system must discover and invoke Zoom tools dynamically, which describes the assistant.

The guide also advises using both when an architecture requires stable API automation plus AI-driven retrieval and assistance. If the firm wants the job and the assistant, it can build the first with zoom-rest-api and the second with zoom-mcp.